Coupler.io appears in the Claude marketplace as a plugin, and its entry offers an "Add to Claude" option for adding it to Claude. The listing carries the tagline "Access business data from hundreds of sources." That line sums up the plugin's role: it brings business data, drawn from a large number of sources through Coupler.io, into Claude.